**Decision guide: settings for the retail demo in anthropics/commerce-agents**

The retail example in Anthropic's anthropics/commerce-agents repository (the made-up ACME store, with a storefront agent and a merchant portal agent) has a few variables that change what it does. These questions show which ones apply.

**Will you chat with an agent?** If so, provide `ANTHROPIC_API_KEY` in the repo-root `.env` or in the environment. Browsing the catalog and using the portal's widgets work without it.

**How should a staged merchant change go live?** By default, a restock, listing fix or promotion is applied by the button on its preview card. If an approval typed in chat should be enough, set `MERCHANT_REQUIRE_HOST_APPROVAL=0`.

**Do you want the hosted sandbox for analysis?** The two agent configs live in `api/agent_config.py`, and analysis is already on there. `MERCHANT_ANALYSIS_CODE_EXECUTION=1` adds the hosted sandbox.

**Should analysis use a different model?** `MERCHANT_ANALYSIS_MODEL` overrides the model of the analysis delegate.

**Do you want to start each process yourself?** Instead of using the launcher script, run `npm ci` in `examples/` and then start the API and the web apps separately:

```bash
uvicorn retail.api.main:app --app-dir examples --reload --port 8000
(cd examples/retail/storefront-web && npm run dev)     # :3000
(cd examples/retail/merchant-web && npm run dev)       # :3100
```

The API listens on port 8000, the storefront on 3000 and the portal on 3100.

| Goal | Variable |
|---|---|
| Chat on either surface | `ANTHROPIC_API_KEY` |
| Chat approval applies a change | `MERCHANT_REQUIRE_HOST_APPROVAL=0` |
| Hosted sandbox for analysis | `MERCHANT_ANALYSIS_CODE_EXECUTION=1` |
| Different analysis delegate model | `MERCHANT_ANALYSIS_MODEL` |